Transcripts that last until deletion follow from sessions being stateful resources, and they belong to an Anthropic feature that falls outside zero data retention (ZDR) unless it is self-hosted under Legacy ZDR. Developers can use it in beta through Claude Models on Google Cloud (Anthropic managed), Claude Platform on AWS or the Claude API. The feature is Claude Managed Agents, identified by the beta header `managed-agents-2026-04-01`.